The effort levels of Claude Haiku 5.5, set with `output_config.effort` in the Messages API, suit different jobs. `low` costs the least and responds fastest, which fits chat, short tool tasks and simple high-volume requests. Its weakness shows in long agent prompts, where the model is more likely to skip a search, stop early or skip a check. `high` fits knowledge work, longer agent tasks and strict instruction following. `xhigh` and `max` belong only where evals show a quality gain, and at those levels Claude Sonnet 5.6 should be compared on performance, cost and speed.